Before touching the requirements file of a ski-resort chat assistant, an engineer pauses at the square brackets after the package name. A major-version jump often renames optional install groups, and she doesn't want the Monday deployment to fail over a missing one.

She can leave the brackets alone. The extras of the `anthropic` Python package, meaning the optional dependency groups named in brackets, are unchanged from 0.x to 1.x: `anthropic[bedrock]`, `anthropic[vertex]` and `anthropic[aiohttp]` keep their names. Only the version specifier is rewritten, in the file's existing style:

```text
anthropic[vertex]>=1,<2
```

One related detail applies to `anthropic[aiohttp]`. In 1.x the aiohttp transport ships inside the SDK, and that extra installs only `aiohttp`. After the edit, she regenerates the lockfile with the project's own tool and confirms that the deployment runs Python 3.10 or newer, which 1.x requires.